**Q: I'd like to contribute to Claude Code Action for the first time. I assume I have to install act by hand along with everything else. Is that right, and what is "everything else"?**

A manual install of act isn't needed, because the project's test script installs it automatically. The CONTRIBUTING.md file of the anthropics/claude-code-action GitHub repository lists four prerequisites in total:

- the Bun runtime
- Docker, for running GitHub Actions locally
- act (the nektos/act project on GitHub), installed automatically by the test script
- an Anthropic API key, for testing

That leaves three items for you to arrange yourself: Bun, Docker and the API key. Claude Code Action is the general-purpose Claude Code action for GitHub pull requests and issues.